**Effort as a two-way control in thinking troubleshooting (Claude API)**

Effort moves up or down depending on the symptom. Raise it when responses came back without a thinking block and those requests needed more reasoning. Lower it when an answer stopped at `max_tokens`, the limit shared by thinking and text, because of reasoning the request didn't need. Raising has a ceiling on what it promises: there is no effort level at which a thinking block is guaranteed, since adaptive thinking lets Claude skip thinking on requests it can answer directly.